**I always assumed slash commands were interactive-only. Can I trigger one of my skills from `claude -p`?**

Yes, many of them work in Claude Code's non-interactive `-p` mode. User-invoked skills and custom commands run when the prompt begins with the slash name, so put it at the very start and replace `skill-name` with your own:

```bash
claude -p "/skill-name"
```

There are two limits. Skills that come from MCP servers aren't supported in `-p` mode. Built-in commands that only run in the terminal interface, with `/login` as an example, aren't available there either.